`Agent-Identity-Token` is the header that carries an agent identity token (the signed JWT naming an agent) when a self-hosted Claude Managed Agents server also sends a vault credential to the MCP server. The header holds the token with no `Bearer` prefix. It is used when the MCP server entry has `agent_token_header` instead of `auth`:

```yaml
mcp_servers:
  - type: url
    name: tickets
    url: https://mcp-gateway.example.com/tickets
    agent_token_header:
      audience: https://mcp-gateway.example.com
```

The vault credential stays in `Authorization`, just as it does for an entry with neither field.